Comparing price lists in a spreadsheet, a logistics developer picks the Claude model with the lowest rate per token for his shipment-tracing agent and assumes it will produce the smallest bill.

That assumption can fail, because on the Claude API per-token price is not per-task cost. An agent works over several turns, and what a finished task costs depends on how many turns and tokens it takes. A more capable model that finishes in fewer turns can be cheaper end to end, and the same goes for a newer model.

The figure for him to compare is dollars per task. He builds an eval, a fixed set of shipment cases with a quality bar, runs each candidate model through it, and records the pass count, the number of requests and the cost per task before choosing.